`POST /rest/api/v1/getdocuments` is the Glean Client REST API endpoint that fetches full document details, including text content, by document ID. Its `documentSpecs` array is required. Each entry is either `{"id": "..."}`, the preferred form, or `{"url": "..."}`, which only real Glean accepts. The enterprise-search skill's API reference gives this request:

```bash
curl -sS "${GLEAN_BASE_URL}/rest/api/v1/getdocuments" \
  -H "Authorization: Bearer ${GLEAN_API_TOKEN}" \
  -H "Content-Type: application/json" \
  -d '{"documentSpecs": [{"id": "12345"}], "includeFields": ["DOCUMENT_CONTENT"]}'
```